**Advanced > Transport** is a setting found in some forms of Claude's **Add custom connector** dialog, which adds a remote Model Context Protocol (MCP) server by URL. Where the setting appears, leave it alone unless the server's documentation instructs you to change it. The URL you enter also affects the transport: one that ends in `/sse` selects SSE, which is the older transport.